**Troubleshooting: a 400 error after adding thinking titles**

*Symptom.* An organization with HIPAA enabled calls the Claude Messages API with thinking, the feature that has Claude reason before it answers. Requests succeed until the application starts sending the `thinking-display-titles-2026-12-01` beta header. From then on, the API returns a 400 error.

*Cause.* That beta header belongs to thinking titles, which show a short status line while Claude thinks. Thinking itself is HIPAA eligible, but thinking titles are not. A HIPAA-enabled organization that includes the header gets a 400 error in response.

*Fix.* Remove the `thinking-display-titles-2026-12-01` header from the request. The `thinking` field can stay, since the exclusion concerns titles.

*Related questions that come up during this fix:*

- **Which endpoint does the eligibility cover?** Both the HIPAA eligibility and the zero data retention eligibility of thinking are stated for `/v1/messages` called with `thinking`.
- **Does thinking qualify for zero data retention (ZDR)?** Yes. It is ZDR eligible, although restrictions apply to the models classed as Covered Models. Check whether the model in use is one of them.
- **Should thinking be disabled to clear the error?** No. The header triggers the error, so the header is what has to go. Disabling is also not universally possible: `thinking: {"type": "disabled"}` turns thinking off only on models that accept that value.